**Q: As an admin of a third-party Claude Desktop deployment, I want to block plugins from reaching a few specific remote MCP servers, even though our allowlist is broad. Is there a denylist?**

Use `deniedPluginMcpServers`, which Claude Desktop v2.16120.0 (2026-09-29) added for third-party (3P) deployments. It holds URL patterns for remote servers that plugins may not connect in Cowork, Chat and Code sessions. In Code sessions it reaches further and also blocks matching servers from Claude Code's configuration files. The denylist wins over the allowlist: a matching server stays blocked even when `allowedPluginMcpServers` admits it, so your broad allowlist can stay as it is. Leaving the key unset or empty blocks nothing.